**Q: I route Claude Code through our LLM gateway with `ANTHROPIC_BASE_URL` but stay signed in with claude.ai. Why can I still pick the `[1m]` models when I have no usage credits?**

Claude Code checks plan requirements for the `[1m]` variants, the 1 million token context versions of Opus 4.6 and Sonnet 4.6, only when it connects to the Anthropic API directly. When `ANTHROPIC_BASE_URL` points at an LLM gateway and your saved claude.ai login remains the active credential, it skips the usage-credit check.

As a result, the `[1m]` options stay available in `/model`. Being able to select one doesn't guarantee that it works, because the gateway decides whether the request succeeds. Versions before v2.1.229 were stricter and rejected `/model sonnet[1m]` in this configuration when they couldn't confirm usage credits.